**Q: I assumed data retention terms were set once per account and covered every Claude model. Can Claude Fable 5.2 really have its own requirement?**

It can, and it does. Claude Fable 5.2 requires 30-day data retention. A legacy zero data retention (Legacy ZDR) arrangement allows Claude Opus 5, but it doesn't extend to Claude Fable 5.2 unless Anthropic expressly authorizes that.

On the Claude API, the rule is enforced on each request: if the organization or workspace doesn't have 30-day retention, a call to `claude-fable-5-2` comes back as a 400 `invalid_request_error`. An organization on Legacy ZDR should settle this before any other migration work, either by enabling 30-day retention for the workspace or by confirming eligibility with its Anthropic account team.